**Q: I'm the front-end person on our team, and I've been asked to build the entry point for Claude's Linked billing. Do I have to design it myself, and where should it go?**

You don't need to design it. The entry point for Linked billing, a Claude Platform beta feature, is a "Link your Claude organization" button, and its HTML, colors, and logo are provided ready to copy. Put it in the part of your product where customers manage billing or integrations. Clicking it begins the approval: the browser sends the click to your back end, which sends a pushed authorization request to `auth.claude.com` and redirects the customer to the page where they approve your app.